Workloads don't have to switch all at once when a team leaves an existing Anthropic organization for Claude on Google Cloud. The old and new organizations don't depend on each other, so requests can run through both at the same time, and billing for the old one continues as it is. This gradual cutover is available when the destination is Claude Models on Google Cloud (Anthropic managed). One check belongs ahead of moving production traffic: the rate limits of that offering.